**Textbook passage: the reach of a qualifier in the Messages API's availability tables**

Two short tables describe the availability of the Claude Messages API, the Claude Platform interface for direct model prompting. Between them they hold three statuses, and only one of the three has a condition attached.

The first table concerns API support, and it consists of a single row. The status is "Available" and the models are "All models". With no second row and no exception, the Messages API is not confined to a subset of Claude models.

The second table concerns data handling for the endpoint `/v1/messages`. It has a column for each of two programs, zero data retention (ZDR) and HIPAA readiness:

| Item | Zero data retention | HIPAA |
| --- | --- | --- |
| Status | Eligible (restrictions apply to Covered Models) | Eligible |
| Details | Standard API calls for generating Claude responses. | — |

The Messages API is eligible under both programs, but the columns are not symmetrical. The ZDR column says what its eligibility covers, namely standard API calls that generate Claude responses, and it adds restrictions for the models that Anthropic terms Covered Models. The HIPAA column says "Eligible" and leaves its details cell with a dash, so nothing further is listed.

The parenthetical restriction belongs to the cell in which it stands. A summary that applies it to HIPAA adds a condition that the HIPAA entry does not state. A summary that applies it to model support wrongly implies that some models cannot be used with the Messages API. A summary that leaves it out of ZDR overstates that eligibility.